**What does the bracketed tag on a Claude Code permission prompt mean?**

*I got a confirmation prompt marked `[settings]`, and another day one starting with `[plugin:`. I have hooks all over the place, so what are these telling me?*

Those labels appear when a `PreToolUse` hook returns `permissionDecision: "ask"`, and they identify which kind of configuration the hook came from:

- `[settings]` covers a hook from any settings file or from agent frontmatter.
- `[plugin:<name>]` marks a plugin's hook and includes the plugin's name.
- `[skill]` marks a hook defined in skill frontmatter.

Because `[settings]` covers both settings files and agent frontmatter, check both places when tracing a prompt that carries it.